A developer at a retail chain writes an internal tool that administers the company's Claude Enterprise organization with an Enterprise Admin API key. While filling in an inventory of credentials, he looks for the date when the key will stop working, and he guesses that the company's new network restriction adds some kind of time limit.

There is no such date. In a Claude Enterprise organization, an Enterprise Admin API key doesn't expire. The network restriction is IP allowlisting, a beta feature that accepts covered requests only from listed IP ranges. It covers the Admin API when the key covers only that organization, so it limits the places from which such a key works. Duration is outside its scope: the allowlist never shortens a key's life. His inventory should record the key as non-expiring.